**Memo to a new teammate: why we build evals for our Claude features**

Welcome to the team. Before you edit the prompt of our Claude-powered help assistant, here is how we decide whether an edit is an improvement.

We use an eval, which tells us whether the app is working. The need is sharpest just before something changes, such as a migration to a new model, a rewritten prompt or a new tool. In each of those cases we have to know whether the change helped, and the eval supplies that answer.

You need three ingredients to have one. The first is a set of example inputs, which for us means the kinds of questions the assistant receives. The second is a way to run the app on each of those inputs. The third is a way to grade every output that comes back.

Our quality bar is the one the `claude-api` skill sets for this work: the eval should be good enough that deploy decisions could be made with it. If you wouldn't ship or hold a release on the result, it is not finished.

To build one, run:

```
/claude-api build-eval
```

The command conducts an interview. It asks you questions and works through sign-offs with you, and it does not summarize eval theory back to you. What you should have at the end is a runnable eval that you trust, and a document about evals is not the goal.